A bootcamp instructor is preparing a whiteboard lesson and needs a short, concrete list of the parts that go into an AI agent. Andrew Qu, Vercel's Chief of Software, offered one when he described eve, the agent-building framework he said Vercel was releasing. In his interview with Anthropic, Qu said there are really four things that make up an agent: tools, the initial system instructions, skills, and channels. Channels, in his definition, are the interfaces for communicating with the agent. The instructor should credit the breakdown to Qu, and can add that he didn't treat the four parts equally: he named skills as one of eve's core pieces and said they are probably the biggest thing people customize.